**Bedrock upstream with `assume_role` and `session_name`**

In the Claude apps gateway's `gateway.yaml`, a `bedrock` upstream that combines `assume_role` with `session_name` attributes AWS costs to individual developers. `role_arn` names the IAM role to assume, and that role may live in the gateway's own AWS account. `session_name` takes `email` or `sub`. With the empty `auth` block, the gateway's own role only calls STS. This needs Claude Code v2.1.281 or later on the gateway.

```yaml
upstreams:
  - provider: bedrock
    region: us-east-1
    auth: {}
    assume_role:
      role_arn: arn:aws:iam::123456789012:role/claude-gateway-bedrock-user
      session_name: email              # or sub
```